**Testing new builds while members stay put**

Members can remain on a known version while CI examines newer ones, at the price of a permanent change: every later build must be promoted before it is served. The change is a pin, and it cannot be removed. From then on, your uploads are stored only. Make the request even if members already have the chosen version, and even if the plugin was pinned some other way, since it moves the pin to being set through the API. In the Claude Enterprise Plugins API, the request is `POST /v1/organizations/plugins/{plugin_id}` with `served_version_id`.